"MCP Task" is the term in Claude Managed Agents (beta) for an MCP tool call that the MCP server runs as a long-running job. Such a call can go on past the usual time limit for an MCP tool. The agent isn't held up by it and can turn to other work while it runs. The script that made the call receives the result once the MCP Task ends. MCP Tasks are available only in sessions that have async tools.